**Does the patent triage in Anthropic's claude-for-legal repo actually answer things like whether a patent is enforceable, or does it just raise them?**

It raises them. The `fto-triage` skill, part of the ip-legal plugin in the claude-for-legal repository, instructs Claude to attach a list of open questions to every patent that the triage surfaces. These are the questions that a real freedom-to-operate (FTO) study, meaning a full analysis of whether patents block a product, would answer. The instruction is to list them plainly rather than settle them inside the triage. That matches the skill's stated role: a structured first look at potentially blocking patents, not an FTO opinion, with patent counsel deciding anything uncertain.